**Do I have to put a repository in a bundle before Claude Tag can use it? We've got one repo that only a single channel needs.**

A bundle isn't required. In Claude Tag admin settings, three pages each offer the repositories that the Claude GitHub App's installations reach: the GitHub page, a bundle's page, and a workspace's or channel's own page. That means you can grant a repository that no bundle holds yet. For your single channel, pick the repository for that place on the GitHub page or add it from the channel's own page. A bundle is for giving a group of places, such as several workspaces or channels, the same set of repositories.